**Why the draft can come second**

A tool that does almost nothing can be done before an agent has produced a release note. That can happen in the Python async tools tutorial for Claude Managed Agents (beta): the client requests the note while the deploy is running, yet the draft has no guaranteed lead. The cause is a simulated deploy that lasts only 2 seconds:

```python
def run_deploy(tool_input: dict[str, object]) -> str:
    time.sleep(2)
```

Those are the first lines of the stand-in, `run_deploy`.